The same typo, `nmae` for `name`, sits in two lines of a script for a climbing-gym membership bot. One line errors out. The other quietly prints far more data than anyone asked for.

In the `ant` CLI for Claude Platform, the result of a `--transform` GJSON path that matches nothing depends on what it ran against.

Against a response body, the command fails: an error and the body go to stderr, stdout stays empty, and the exit code is 1. This covers commands returning one resource and list commands using `--format raw`. The request has already been sent by then, so a create or change still takes effect.

```bash
ant beta:agents retrieve --agent-id agent_01... --transform nmae
```

Against each item of a list or stream, the item prints in full and the command doesn't fail.

```bash
ant beta:agents list --transform nmae --format jsonl
```